Sota maintains the agents for a small travel agency. The agency has stopped using one of its booking tools, and the credential for that tool is still stored in a vault. He wants to retire that single entry and is looking for the right call.

The Claude API has a beta endpoint for this, Archive a Credential. A credential here is an entry stored in a vault, and archiving it takes one `POST` request to `/v1/vaults/{vault_id}/credentials/{credential_id}/archive`. Sota fills in the vault's identifier and the credential's identifier:

```bash
curl https://api.anthropic.com/v1/vaults/$VAULT_ID/credentials/$CREDENTIAL_ID/archive \
    -X POST \
    -H 'Content-Length: 0' \
    -H 'anthropic-version: 2026-10-21' \
    -H 'anthropic-beta: managed-agents-2026-04-01' \
    -H "Authorization: Bearer $ANTHROPIC_API_KEY"
```

The method is `POST`, and the path ends in `/archive`. The call returns the credential object.